On a whiteboard, the lead of a film-script breakdown service tries to sketch who talks to whom when a production company agrees to cover its Claude costs. Linked billing, in the Claude Platform OAuth beta, involves three parties: the customer's browser, the service's back end and `auth.claude.com`.

The back end creates a user profile, its record for the customer, once. After the person clicks the link button, the back end sends a pushed authorization request to `auth.claude.com`, receives a `request_uri` and redirects the browser to the approval page. There the person signs in, selects an organization and approves. The browser returns with a code and delivers it to the back end. To finish, the back end checks `state` and `iss`, sends the code to `auth.claude.com` in the code exchange, and stores the connection ID and OAuth tokens that come back.